Switching off Anthropic Human Review is the subject of its own approval from Anthropic in Enterprise Frontier Safeguards, a beta offering. That approval can come up when you attach a customer-owned bucket to a workspace with the Admin API's External Storage attach request. The error tied to it is `approval_required`. An error about the workspace not being approved to use External Storage carries a separate code, `grant_required`, so read the code to learn which approval to seek.